To have Claude look through chat, email, calendar and docs for todos that were never captured, and propose new entries for workplace memory, a user of Anthropic's productivity plugin adds a flag to the update command:

```bash
/productivity:update --comprehensive
```

Without the flag, `/productivity:update` does a narrower job: syncing tasks from external tools, triaging stale items and checking memory for gaps. The flagged run includes all of that work too. Both are modes of the `update` skill in anthropics/knowledge-work-plugins.